Claude for PowerPoint turns raw data into native charts and diagrams, which can be edited directly in PowerPoint and are not static images. Prompts to the add-in for this kind of data visualization include:

- "Convert these bullet points into a process flow."
- "Create a bar chart from this data table."
- "Add a pie chart showing market share breakdown."